**Acceptance checklist for a harness that adds time awareness**

Run through these items before shipping an agent loop on the Claude API that copies the technique Anthropic measured with Claude Opus 5.5: an urgency sentence plus an elapsed-time clock. In a team, the "lead" is the agent that starts "helper" agents through a tool and gives each a brief.

**Sentence**

- [ ] The wording is: "Time matters here: do not spend time that can be avoided, and the earlier a correct result is obtained, the better."
- [ ] It ends the task in the agent's first `user` message, after a blank line.
- [ ] It also ends every helper's brief.

**Clock**

- [ ] The value is whole seconds, formatted like `[elapsed 252s]`. In Python: `f"[elapsed {int(seconds)}s]"`.
- [ ] Each request gets one at the end of the newest `user` message, and the first request is no exception.
- [ ] On the first request it sits in a separate text block following the task.
- [ ] In a message with tool results, it follows a blank line at the end of the last tool result's text.

**Caching and consistency**

- [ ] No code removes or rewrites old clocks. Leaving them in place is what lets the next request match the cached prefix.
- [ ] The system prompt is left as it was.
- [ ] The lead and all helpers read one shared clock.

**Evidence gap**

Test the helper path on your own tasks, since Anthropic's runs say little about it. With no cap on helpers and without the time changes, the Claude Opus 5.5 lead started one in 5 of 300 attempts on the DRACO research benchmark, 13 of 1,479 on Humanity's Last Exam, and none of 280 on a physics set. Those team results mostly reflect a lead working alone.